Each time Ingrid edits her prompt for classifying museum catalog entries, she reruns her whole test set on three Claude models, goes to lunch, and reads the scores afterwards. The repeated runs add up, and she would like the testing itself to cost less.

The Batch API fits this situation. It processes requests asynchronously, and it runs the same Claude models at half the price on input and output tokens. An eval, a set of test cases run on every model and scored against expected answers, suits it well because nobody waits on the answers. Ingrid sends her eval's requests through the Batch API and scores the results once they are processed.

One caution applies when she compares the models on cost: every model's figure must be worked out at batch rates, or every model's at standard rates, never a mixture.